Changing one member of a browser or computer toolset in a Claude Messages API request does not require listing the other members. Only the members being changed need a key, and every unlisted member keeps its own defaults. These per-member overrides go in the `configs` object, under each member's name, on either `browser_toolset_20260801` or `computer_toolset_20260801`. When nothing needs overriding, an absent field, a null and an empty object give the same result. This entry overrides only `zoom`:

```json
{"type": "computer_toolset_20260801", "configs": {"zoom": {"enabled": false}}}
```